An IT administrator, Gwen, gets a ticket from an engineer on the company's Team plan who cannot get the million-token version of Claude Sonnet 4.6 working in Claude Code. Two things need checking. First, the 1M token context window, which is the amount of content the model can hold in a session, is reached for Claude Sonnet 4.6 by using the `/model` command and selecting:

```
claude-sonnet-4-6[1m]
```

Second, usage credits must be enabled to access it. On paid Claude plans (Pro, Max, Ultra, Team, Enterprise), the only exception is usage-based Enterprise plans, so a Team plan needs credits turned on. Gwen should not apply the Claude Opus 4.6 rule here: that model's 1M window requires usage credits on Pro, while Claude Sonnet 4.6 requires them everywhere except usage-based Enterprise.